`npi_lookup_provider` is a tool of the NPI MCP connector that looks up a specific provider by their 10-digit NPI number. It returns demographics, addresses, specialties and identifiers. The tool is documented in the Healthcare MCP Tool Reference, which is part of the Prior Authorization Review Skill in Anthropic's anthropics/healthcare GitHub repository.